# Walkthrough: what an interrupt changes, and what it leaves to you

Follow one Claude Managed Agents session with async tools (beta, header `managed-agents-2026-04-01`). The agent has asked the developer's application to handle a call that re-encodes a batch of videos, and the application's worker has started on it.

**An error arrives.** The stream shows a `session.error` event, yet the session status is still `running`. Nothing is broken in the status reporting. Plenty of errors stop the agent while its scripts stay open, and open scripts keep the session `running`.

**The developer interrupts.** Interrupting the agent ends the open scripts. Request layout can matter here: when a session is at `requires_action`, sending `user.interrupt` in the same request as a `user.message` event returns a 400. The rule for that state is to send the interrupt alone. It also bars pairing the message with `user.define_outcome`, and outcomes wait until the calls are answered.

**The call shows an error result.** The application never sent one. The server closed the call at the interrupt, and a closed call gets an error result.

**The worker needs its own stop.** If the re-encoding must not continue, the developer's code has to halt it. The handler for the error result is a natural place to cancel the job.

An interrupt is only one origin of such results. A call that was denied gets an error result as well, and so does a built-in call or an MCP call that fails. A handler that sees an unexpected error result shouldn't conclude from that alone that someone interrupted the agent.